`AnthropicServiceException` is the class that every Anthropic Java SDK exception for an API error response extends. Catching it gives access to `headers()`, which exposes the headers of that response. Calling `values` with a header name returns the header's values as a list, as with `retry-after` in this snippet.

```java
try {
    client.messages().create(params);
} catch (AnthropicServiceException e) {
    var retryAfter = e.headers().values("retry-after");
}
```